A puzzle publisher checks logic puzzles for unique solutions with a PHP script. The developer upgraded it from Claude Opus 5 to Claude Opus 5.6 by changing the model name alone, and now wants a dial to make the model dig deeper on the hardest puzzles. Her first idea is to grant it more reasoning tokens.

A thinking budget is the wrong dial here. On Claude Opus 5.6, Claude Sonnet 5.6 and Claude Opus 5.5, thinking is always on, a budget returns a 400, and depth is controlled by effort. In the Anthropic PHP SDK, effort is set in the `outputConfig:` argument of `$client->messages->create()`.

The defaults matter for her upgrade. Effort defaults to `medium` on those three models, while Claude Opus 5 defaults to `high`. Her script never set effort, so it moved from `high` to `medium`. Setting effort to `high` explicitly in `outputConfig:` restores the earlier level.